While reconciling several months of Claude API usage, a controller at an engineering consultancy notices that similar-sized requests carry one long-prompt label in older rows and another in newer rows. He worries that the company was charged inconsistently.

The labels are the `context_window` values (`"0-200k"` or `"200k-1M"`) in the legacy Messages usage report, `GET /v1/organizations/usage_report/messages`. The report classifies a request by comparing its prompt size with its model's own long-context boundary. Where it cannot determine that boundary, it uses 200k instead.

Usage stored before this classification took effect may still be reported under its earlier value until it expires. That holds at any `bucket_width` (the report's time granularity), so switching from daily to hourly data will not necessarily relabel those rows. Billed amounts are not affected. For new integrations, the replacement is `GET /v1/organizations/analytics/usage`.